Stretching a 200-word page to 1,200 words with filler leaves both human readers and machines worse off. Shortness is not what sinks a thin page; failing to answer anything is. So the right length is however long it takes to answer the question, with no word count to hit. This position on length belongs to content_rewrite.md, a reference file in the seo-ai-visibility skill of Anthropic's small-business plugin.